**Glossary: terms met when extending Claude with tools and skills**

**Agent Skill.** On Claude Platform, a folder that uses the `SKILL.md` format. See also *Skills API*.

**Code Execution tool.** The Claude Platform tool whose usage includes uploading files and reusing a container. It is distinct from *PTC*, although both concern running code.

**Fine-grained Tool Streaming.** A Claude API feature that delivers a tool's input to the client while that input is still being written. The client cannot count on complete, well-formed data and must handle *partial or invalid JSON*.

**Memory tool.** A command-driven tool on Claude Platform that uses a directory structure.

**Partial or invalid JSON.** What a client may be holding when it uses Fine-grained Tool Streaming. For instance, a client that shows a long tool input as it arrives has to tolerate text that does not parse.

**PTC.** Short for Programmatic Tool Calling. With PTC, tools are invoked from code, and the feature operates under a script execution model.

**`SKILL.md`.** The format used by Agent Skill folders.

**Skills API.** The Claude Platform API for skills, located at `/v1/skills`.

**`skills-2025-10-02`.** An identifier found in some Skills integrations. An integration that is on it has migration steps to follow.

**Text Editor tool.** A Claude Platform tool that, like the Memory tool, is driven by commands. It has a schema and a reference implementation.